Financial analysis in Claude that draws on Morningstar's proprietary data and research is the stated purpose of one entry in the plugin marketplace on claude.com. The analysis works through the Morningstar MCP server, which supplies the data and research. That marketplace entry is the Morningstar plugin, and its page offers an "Add to Claude" link.